Finding out from a shell how many tokens a short user message takes on `claude-opus-5-5` needs one curl command against the Claude API. The key stored in `ANTHROPIC_API_KEY` goes in an `Authorization: Bearer` header, and the version header is set to `2026-10-21`. No Message is created, because the command targets the Token Count endpoint, `/v1/messages/count_tokens`:

```bash
curl https://api.anthropic.com/v1/messages/count_tokens \
    -H "Authorization: Bearer $ANTHROPIC_API_KEY" \
    -H 'anthropic-version: 2026-10-21' \
    -H 'Content-Type: application/json' \
    -d '{
          "model": "claude-opus-5-5",
          "messages": [{"role": "user", "content": "Hello, world"}]
        }'
```